**Stopping automatic checks once usage credits are in play**

Near a grant deadline, a pharmacology researcher sees a notice above the message box in her Claude Science chat. Her chat is now using usage credits instead of her plan's included usage, and she wants to spend them on new analyses rather than rechecks.

Auto-review, the feature that has Claude check its work after running code, keeps running when a chat uses usage credits. Each review, and any fix that follows, counts toward usage, so it draws those credits down faster.

In the notice, she selects **Turn off auto-review**. This turns it off for all her chats, and it also stops an automatic review that is running in the chat she has open. With auto-review off, she can still run the Reviewer on demand for the results that matter most.